Aisha builds mobile apps with Claude Code. When an edit breaks the build, she wants Claude to halt right there and wants to see why. Until now she has watched the terminal and interrupted by hand.

A Claude Code hook, a command that runs automatically at an event such as `PostToolUse`, can do this through JSON output. Her script runs the build and, on failure, exits 0 and prints:

```json
{ "continue": false, "stopReason": "Build failed, fix errors before continuing" }
```

Setting `continue` to `false` makes Claude end the current turn after the hook runs. The `stopReason` string is the message shown to the user when `continue` is `false`, so Aisha sees the cause. The message also stays in the conversation, so Claude sees it if she continues. Inside a subagent, only that subagent stops, and on `PreToolUse` the tool call isn't blocked unless the hook also returns `permissionDecision: "deny"`.